The build broke on a public library's catalog-enrichment tool right after a developer moved its request code into a new file. The tool calls the Claude API from C# over raw HTTP, without the Anthropic SDK, and passes along OpenTelemetry trace context so that API spans (records of single operations) join its own traces. Four type names no longer resolve.

They come from two namespaces. `TraceContextPropagator` and `PropagationContext` are in `OpenTelemetry.Context.Propagation`. `Activity` and `ActivitySource` are in `System.Diagnostics`.

```csharp
using System.Diagnostics;                  // ActivitySource, Activity
using OpenTelemetry;
using OpenTelemetry.Context.Propagation;   // TraceContextPropagator, PropagationContext

var source = new ActivitySource("MyService");

new TraceContextPropagator().Inject(new PropagationContext(Activity.Current?.Context ?? default, Baggage.Current), request, (carrier, key, value) => carrier.Headers.Add(key, value));
```

The `ActivitySource` starts the tool's own spans, and the `Inject` call writes the active span's trace context into the headers of `request`.